**`.vscode/mcp.json` and the Claude Code extension**

`.vscode/mcp.json` and a VS Code profile's `mcp.json` file can define Model Context Protocol (MCP) servers, but an entry in either one isn't enough for Claude to use the server in the Claude Code VS Code extension. Those servers must be added in the extension's `/mcp` dialog too. Type `/mcp` in the prompt box, click **Add server**, and fill in the name, the transport with its command or URL, and the scope.